**My agent goes quiet for five minutes whenever Claude runs my test suite. Is there a way around that?**

Async tools in the Claude API are built for this case. When Claude calls the slow tool, your application answers immediately with a running result, a `tool_result` saying the work has started. Once the tests finish, you send the real output as a later result for the same call. The agent doesn't sit silent in between.

The feature is intended for custom tools whose work takes minutes. You need a model that supports async tools and a tool loop that you wrote yourself. If your requests go through an SDK or the CLI, upgrade to the latest version first.